A language-tutoring agent on the Claude API learns on Monday that a student confuses two past tenses. On Thursday the student opens a new conversation and the tutor knows nothing about it. A server restart in between would wipe the developer's in-process notes too.

Memory is the pattern for state that has to last across sessions, beyond a single conversation. Claude reads and writes files in a `/memories` directory, and what it saves there survives process restarts. The tutor can record the tense problem in a file on Monday and read it back on Thursday.

The memory tool is client-side. Anthropic defines its name, schema and Claude's usage pattern, while the developer's harness, the code that handles Claude's tool calls, executes it. The developer implements the storage backend. Context editing and compaction would not solve this problem, because both work only inside one session.